Choosing one user profile for an entire application, or having setup create it and send Anthropic the answer given, is the step that follows a **No** in the Claude Console. The **No** responds to a question about end users that can appear while creating an Enterprise Frontier Safeguards (EFS) workspace. Admins decide how to respond by applying the test for promptable and non-promptable offerings.